`client.organization.federation.issuers` is the Anthropic Python SDK resource for an organization's federation issuers. `create(**params)` calls POST /v1/organizations/federation_issuers. `retrieve(federation_issuer_id)` calls GET /v1/organizations/federation_issuers/{federation_issuer_id}, and `update(federation_issuer_id, **params)` calls POST on the same ID path. Those three return a `FederationIssuer`. `list(**params)` calls GET /v1/organizations/federation_issuers and returns `SyncPageCursor[FederationIssuer]`. The code uses `client` for the SDK client and `params` for request parameters.

```python
issuer = client.organization.federation.issuers.create(**params)
issuer = client.organization.federation.issuers.retrieve(federation_issuer_id)
issuer = client.organization.federation.issuers.update(federation_issuer_id, **params)
page = client.organization.federation.issuers.list(**params)
```